Which endpoint your Python code uses today decides whether location needs attention in a move to Claude Models on Google Cloud (Anthropic managed). If it's a regional or multi-region one, look up the location the Anthropic managed offering uses as part of the migration. On Claude Models on Google Cloud (Google managed), you can recognize the global endpoint by the value `"global"` given to the `region` argument of `AnthropicVertex`:

```python
from anthropic import AnthropicVertex

project_id = "MY_PROJECT_ID"
region = "global"

client = AnthropicVertex(project_id=project_id, region=region)
```